**I'm triaging my first batch of Claude Security findings. How should I read a Medium rating?**

A Medium finding has limited impact and one realistic precondition. Limited impact means something like a small amount of non-sensitive data being exposed, and the precondition is something an attacker could plausibly meet, such as having a login. The typical example is SQL injection behind a login that exposes only a few non-sensitive fields. Compare that with High, where the impact is serious: SQL injection behind a login that lets an attacker read and change data belongs there. Claude Security, a beta capability for Enterprise plans, rates each finding by its exploitability in your codebase.